**Finding unfinished simulations before switching conversations**

A chip-design assistant launches timing simulations as async tools, and each one reports back several times. When Claude's threshold compaction (beta header `compact-2026-01-12`) returns a `compaction` block summarizing the conversation, the engineer needs to know which simulations are unfinished.

An async call can have several `tool_result` blocks. Only the latest one before the `compaction` block decides: the call is running if that result has `status: "running"`. An earlier "running" result followed by a final one doesn't count.

On a message thread (beta header `message-threads-2026-08-12`), search your own copy of every message you sent on the thread. Include the request that reached the trigger, which the API didn't store. Timing matters too: run the search after checking that the block's `content` isn't `null` and before sending the create request for the new thread.